The coordinator of a community garden has a problem of format. Claude helped her think through a planting rotation and sketched it as a diagram, but her volunteers meet in Zoom and never see her chat. She asks what a plugin could do to get those ideas in front of them.

The marketplace listing for Zoom Whiteboard for Claude describes this use. According to the listing, the plugin streamlines a workflow "by turning Claude's insights and diagrams into visual whiteboards in Zoom, keeping your team aligned and productive." The streamlining and the alignment are the listing's own claims about the benefit. The mechanism it names is concrete: material produced in the Claude conversation, whether an insight or a diagram, becomes a visual whiteboard that lives in Zoom, where her volunteers already gather.